**My understanding is that a refactor to Anthropic's Computer Use Demo isn't guaranteed a welcome the way a bugfix is. Correct?**

That is correct. The contribution policy for the Computer Use Demo in anthropics/claude-quickstarts draws a line between two kinds of change. Bugfixes, and documentation updates that address correctness issues, are always welcome. Refactors fall under "major changes", a category that also covers feature additions and documentation updates that go beyond correctness. Whether a major change is accepted is at the sole determination of the maintainers. The policy also requires a separate Pull Request for each major change, so a refactor and a new feature have to be submitted as two pull requests.